Is a heading enough to shield a letter as a settlement discussion? A junior lawyer at a staffing agency assumes so and plans to stamp one on a demand to a former client. The `demand-draft` skill in the litigation-legal plugin of Anthropic's claude-for-legal repository says otherwise in item 4 of its pre-draft gate, the checklist run before drafting. It notes that "protection attaches from conduct and context, not merely from labeling the communication." The item calls for researching the settlement-communication protections that apply in the forum: FRE 408 in federal court, the state equivalent otherwise. It then shows what the intake recorded (protected, not protected, or case-by-case) and whether the draft will include or omit settlement-communication markers. The draft is to be structured so that its substance, not just the label, supports the posture, and the lawyer is asked to confirm.